**Version 5.5 is the cutoff for inherited reasoning**

Imagine two conversations in progress, one begun on Claude Opus 5.5 and the other on Claude Opus 5.6, both rerouted to a new model. The first keeps its earlier reasoning, and the second loses it. That is the outcome when the new model is Claude Sonnet 5.6, whose carryover rule covers only Opus, Sonnet and Haiku models at version 5.5 or earlier. A conversation arriving from Claude Haiku 5.5 or Claude Sonnet 5.5 therefore keeps its reasoning too.